**Comparison: what the Sazabi platform does and what its Claude connector adds**

Sazabi's entry in the Claude marketplace describes two related things. One is the Sazabi observability and security platform itself. The other is the connector, which gives Claude access to it. Keeping them apart clarifies which work belongs to which.

**The platform.** According to the listing, Sazabi takes in logs and traces from across a user's stack. It then detects three kinds of trouble automatically: bugs, outages and unusual activity. The listing states that there are no monitors to set up for this. After detection, Sazabi investigates these problems to find the root cause.

**The connector.** With the connector added, Claude can work directly with the user's production data. It exposes two tools to Claude, `execute` and `search`. Two of its listed uses show how it fits into an engineer's work:

- *Questions about logs.* A user can ask in plain English, as in the listing's sample question, "why did checkout errors spike last night?"
- *Bug fixing.* Production context can be pulled into a coding session, so that Claude has the real errors and stack traces in hand while it fixes bugs.

**The division of labor.** Ingesting data, detecting problems and investigating them are described as the platform's functions. Asking about logs from Claude and bringing production context into coding work are functions of the connector.